Eval-driven cost-reduction search fits a Claude-powered app that meets two conditions. The central goal is lower cost at equal-or-better quality, and an eval already exists to measure quality against. It is typically run during a migration from an older model and prompt to a current one. When the app has no eval, this search is the wrong tool, and a no-eval cost checklist takes its place.